**Q: I'm writing an in-house model gateway that validates request bodies against a schema. Any gotchas for traffic from self-hosted Claude Managed Agents?**

Allow `metadata.user_id` in your schema. The server sends this request-body field, which holds the label `cma-server` unless you set `inference.metadata.user_id`, on calls to the Claude API, to Microsoft Foundry, and to a model gateway that accepts the same requests as the Claude API. On those calls, a proxy or gateway of your own must accept the field. If it rejects the field, every model call fails.

Forwarding is the second point. If your gateway or proxy passes a call on to another provider, `metadata.user_id` can go with it.